**Design note: a checkpoint between tool batches in Claude Code**

**Goal.** Stop Claude's agentic loop, the cycle of model requests and tool calls, when one round of calls touches two modules that our team wants changed separately.

**Rejected option: `PostToolUse`.** That hook event fires once per tool, and it fires concurrently when Claude issues parallel calls. Our rule concerns the combination of calls, not any single one.

**Chosen option: `PostToolBatch`.** It fires exactly once with the whole batch, which suits logic that depends on the set of tools that ran.

**Input.** The hook gets the common input fields plus `tool_calls`, an array that describes every call in the batch. Entries carry `tool_name`, `tool_input`, `tool_use_id` and `tool_response`. The checkpoint collects file paths from `tool_input`. If it later inspects `tool_response`, which holds the content of the call's `tool_result` block, it must accept either a serialized string or a content-block array.

**Stopping.** The hook returns `decision: "block"` or `continue: false`, and the loop ends before the next model call. Claude Code takes the blocking message from the JSON `reason` or `stopReason` field, or from stderr on exit 2.

**Wording of the message.** Two readers see it. The user gets it as a warning in the transcript. It also stays in the conversation, so Claude reads it when the conversation continues. We will name both modules and say what should happen next.

**Limit.** Every call in the batch has resolved by the time the hook runs. The checkpoint stops the next model call, not the calls already made.